The agent toolset in Claude Managed Agents is the set of built-in tools that an agent uses in its sandbox, the environment where its tool calls run. Eight tools belong to it: bash, read, write, edit, glob, grep, web fetch and web search. They come with Managed Agents, unlike custom tools, which a developer defines with a name, a description and an input schema.